`cyber` and `efs` are examples of keys inside the `programs` field of a Claude Platform user profile, with `efs` standing for Enterprise Frontier Safeguards. The field holds one key for each Anthropic program, and all keys are present on every user profile. A platform retrieves the user profile and reads `programs` to find out which programs apply to that end customer. The C# and Go SDKs capitalize the names: the field is `Programs`, and these two keys are `Cyber` and `Efs`.